Claude model classes do not specialize in one type of work, Anthropic said in its July 24, 2026 article on model selection. The company does not recommend one class for finance and another for science, and it says every Claude model is trained to excel in areas like coding, agentic tasks and knowledge work. The main difference across classes is how hard a problem they can reliably carry, and what that capability costs in price and speed.